A team building a parcel-locker support dashboard has been steering its agent by hand from a terminal. Now they want buttons in their own app that do the same three things, and they need to know what each keypress actually transmits.

In the terminal view of `ant beta:sessions connect <session-id>`, part of the Anthropic CLI, each intervention becomes an event sent to the Claude Managed Agents session:

| Action | Event |
|---|---|
| Enter, after typing | `user.message` |
| Esc, while the agent runs | `user.interrupt` |
| Answering **Allow tool call?** | `user.tool_confirmation` |

The approval prompt takes over the input line when a tool call is waiting, under `always_ask` or under `auto` with no determination. A reason typed for a refusal travels as `deny_message`. For the dashboard itself, the SDK is the intended route, since application code drives sessions and events through calls such as `events.send()`.